An `approved` function written on the assumption that tool calls arrive one after another is unsuitable for a Go program that gates its Claude API tools inside their handlers. The requirement is that such a gate be safe under parallel calls. The cause is the concurrency of the beta tool runner in the `toolrunner` package (`BetaToolRunner`), which executes the handlers belonging to a single turn at the same time.